**Checking which permissions an RBAC role has (Anthropic TypeScript SDK, beta)**

An admin script that needs the permissions of a given role-based access control (RBAC) role reads them from a sub-path of the role: GET /v1/organizations/rbac_roles/{rbac_role_id}/permissions. The response type in the Anthropic TypeScript SDK is `BetaRBACRolePermissionsPageCursor`. To make the request, give the role ID to the `list` method of the nested `permissions` resource, reached as `client.beta.organization.rbacRoles.permissions` in the beta namespace.

```ts
const permissions = await client.beta.organization.rbacRoles.permissions.list(
  rbacRoleID,
  { ...params },
);
```